Idris upgraded the tool that defines his support team's agents as code, and now every check stops with the message "object required, but have string". Nothing in his files has changed.

The cause is a breaking change in Anthropic Terraform provider 0.2.0 (2026-12-15): settings that were strings in 0.1.0 are now written as objects. `validate` and `plan` report that message until the configuration is edited. The name inside the braces is the old value, in lower case.

Version 0.1.0:

```hcl
effort            = "high"
permission_policy = "always_ask"
```

Version 0.2.0:

```hcl
effort            = { high = {} }
permission_policy = { always_ask = {} }
```

Idris rewrites each affected setting this way. Editing the settings is the first upgrade step; expressions and outputs that read these values need their own edits, and the first plan should be read before it is applied.